Delivering one Zoom Video SDK product on Android, iOS, macOS, and Unity calls for more than one skill from the Zoom plugin for Claude. Each platform has its own entry in the chain: `zoom-video-sdk-android`, `zoom-video-sdk-ios`, `zoom-video-sdk-macos`, and `zoom-video-sdk-unity`. The chain opens with `zoom-video-sdk` and ends with `zoom-oauth`, which brings the total to six skills. This set is given under "Skills to chain" in the plugin's use-case guide "Native Video SDK Multi-Platform Delivery".